**I won't execute a half-streamed tool call, obviously. But should it stay in the history that I send back to Claude Sonnet 5.6?**

Leave it out. In a Claude Sonnet 5.6 stream that uses strict tool use or structured outputs, the `content_block_stop` event is what marks a tool call as finished. A call that never received that event is incomplete, and the rule has two halves: don't run it, and don't include it in a later Messages API request. Track the event for each call as the stream arrives, and discard any call that lacks it. Make sure your handler also copes with an `error` event, because a stream with an unfinished call can end that way.